Logs at a fleet-maintenance company show every alert from Anthropic being handled successfully, yet the same alerts arrive again minutes later. The handler calls a slow paging system first and answers after about 12 seconds.

The cause is the response rule for organization webhooks, a beta feature of the Claude API that sends events about your organization to a URL you register. The endpoint has 5 seconds to return a `2xx` status, and any code in that range is accepted. A different response, or no response in time, counts as a failed attempt, which Anthropic retries.

Reorder the handler: verify the signature, save the event, return `2xx`, and page the on-call engineer afterward. The change matters beyond the repeats, because Anthropic disables an endpoint whose deliveries keep failing.